**Health badge: Healthy, Worth a look, Degraded**

The health badge in the developer portal (beta) summarizes the recent reliability of a Claude directory server using request errors as a share of tool calls in the last 30 days.

| Status | Request errors |
| - | - |
| Healthy | 2% or less |
| Worth a look | Above 2% |
| Degraded | Above 5% |

For this badge, request errors include tool calls rejected for authentication problems. Errors that a tool returns in its own result are excluded.